**Citations content parts**

Citations content parts are the structured pieces of Claude's response that appear on Amazon Bedrock when citations are enabled for a document such as a PDF, using `"citations": {"enabled": True}`. They describe where Claude found supporting evidence for each statement it makes. The details include the specific document, the page numbers, and even the exact text that influenced the response. They are returned alongside text parts, which hold the regular answer.